A contractor has inherited a museum's cataloging tool, a Model Context Protocol (MCP) server that asks the connected client's model to help describe collection items. So far it has sent only written notes. The curators ask whether the same channel is limited to text, since they also have photographs of objects and recorded interviews.

The channel is MCP Sampling, where a server requests language model generations via the client. It is not text-only: servers can request text, audio or image-based interactions, and they can optionally include context from MCP servers in their prompts.

Before extending the tool, the contractor should weigh the feature's status. Sampling was deprecated in protocol version `2026-07-28`, and existing implementations SHOULD migrate to direct LLM provider APIs. The `includeContext` values `"thisServer"` and `"allServers"` are deprecated as well, and servers SHOULD avoid them.